A 50 percent cost reduction is available on the Claude API for developers who have a high volume of Messages requests (requests that send messages to Claude) and can let them run asynchronously. A team labeling a big set of product reviews, for instance, can submit the work here:

```
POST https://api.anthropic.com/v1/messages/batches
```

Halved cost, asynchronous handling and bulk volume are the defining traits of the Message Batches API, which owns that path.